`verify` and `maintenance` overlap in two permissions in Enterprise Frontier Safeguards (beta) customer-owned storage on Amazon S3: both IAM roles read the bucket's configuration and list `inventory/`. They differ in what they read there, since `maintenance` reads the inventory reports and `verify` can read the inventory report manifests. Under `verify/`, the `verify` role writes, reads and deletes test objects and their versions and lists object versions. On the bucket's KMS key it has `kms:GenerateDataKey`, `kms:Decrypt` and `kms:DescribeKey`.